**Q: What does Anthropic say an investment firm actually gets out of using Claude for research and diligence?**

Anthropic's guide "The AI investment firm" states the front-office outcome as wider coverage: analysts and deal teams can cover more names and deals. It adds two specifics. After an earnings release or another company event, Claude updates the model and drafts a first-take note for the analyst to review before the market opens. Analysts can also search the team's past notes and models. These are Anthropic's claims about the result of having Claude act as first reader across filings, transcripts, broker notes, expert calls, data rooms and the firm's own research history.